The Claude marketplace listing for Send, a plugin that publishes HTML created in Claude as a sharable link, describes tasks for agencies, educators, real estate professionals and creators. Agencies can develop graphics, logos, slogans, advertising campaigns and press releases. Educators can produce handouts, quizzes, lesson plans and curricula. Real estate professionals can prepare contracts, purchase agreements, closing statements, deeds and leases. Creators can write stories, articles, newsletters, help documentation and blog entries.